A credit analyst reads a line saying only that a supplier "faces customer risk" and cannot tell whether to worry. He wants to know how big the damage might be, how probable it is, and whether anything softens it.

Anthropic's initiating-coverage skill, found in the equity-research plugin of its financial-services GitHub repository, asks for exactly those details. In Step 6 (Risk Assessment) of Task 1 (Company Research), Claude is told to do four things for each risk:

1. Describe the risk clearly.
2. Quantify its impact if possible.
3. Note its likelihood and severity.
4. Identify mitigating factors.

Only the second instruction is conditional: a number is expected where one is possible. All of this goes into a description of 50-100 words per risk, for each of the 8-12 risks that the step requires.